A page reference back to the originating document for every number, subtotals and totals checked against each other, a balance sheet on which Assets = Liabilities + Equity, and a cash flow that ties to changes in the balance sheet: these checks belong to a zero-tolerance accuracy standard for financial data packs. Missing any one of the critical success factors, of which accuracy is the first, is said to leave the workbook unusable. The standard is written into datapack-builder, a skill that directs Claude within Anthropic's Investment Banking plugin.